**Can an agent use its own identity through a tunnel or custom port?**

No on both counts. An MCP server reached through an MCP tunnel, or listening on a non-default port, is out of reach for workload authorization grants in Claude Managed Agents (beta). Hostnames that are not public, contain non-ASCII characters or end in a dot are excluded too, as are URLs with an embedded username or password or longer than 2,047 characters. An address like `https://mcp.example.com/mcp` has the right form for the `wag` credential's `mcp_server_url` field.